`redacted_thinking` blocks, like ordinary `thinking` blocks, stop being valid when a Claude API message thread (beta) is recreated with a different `system` prompt or different `tools` on a model with preserved thinking. If the new create request still contains them, the API can answer with a "bound to a different conversation" 400 error. Strip both block types from that create request. Keep them out of any later replay too, meaning the full-conversation resend you make when a thread can't be continued. The model then responds without the reasoning those blocks held.